A gain of 20-30% in feature development velocity is the first result listed in Anthropic's customer case study on a large cybersecurity company that gave its developers Claude on Google Cloud. The company credited with that increase is Palo Alto Networks, which was using Claude 3.5 Haiku and Claude 3.5 Sonnet for development work when the case study was written.